**External sharing and email invitations for Claude artifacts**

External sharing lets users publish a Claude artifact that anyone outside the organization can open with a link. Email invitations let users invite named people from outside the organization to one specific artifact. On Team and Enterprise plans, each has a setting of its own. Education and K-12 organizations don't have email invitations.